**Connection status as the second check for a linked billing `403`**

The connection status explains a 403 `user_profile_billing_not_authorized` once the request itself is known to be correct (Claude Platform OAuth linked billing, beta). Check it for the app that you expect. `not_connected` means that the customer hasn't linked through this app, and a link through a separate test app doesn't count. `disconnected` means that the connection ended: `last_revoked_reason.type` gives the reason, and the User profiles page shows **Unlinked**. Until the customer links through this app, a request can bill only you, with `bill_to: "self"`.